Three different time frames apply within a single pull of a client's alternative investments. Net asset value is taken as the most recent one reported. Cumulative items, namely commitment, called-to-date, paid-in, unfunded, cumulative cash flows per position and performance metrics, run from inception. Only recent activity follows the lookback window, and an advisor's cutoff date, when supplied, marks its end. Anthropic's Claude for Financial Advisors plugin specifies this split in the `/alts-brief` skill, which has each window passed to the platform read along with the schema.